**If I subscribe to Announcements in the anthropics/claude-ai-mcp Discussions, I'll only hear about new features, right? I'm more worried about things that might break my server.**

No, new features are just one of five kinds of notice. The Announcements category of anthropics/claude-ai-mcp, the GitHub hub for MCP (Model Context Protocol) integration in Claude.ai, notifies subscribers of protocol changes, with SSE deprecation and Streamable HTTP updates given as the examples. It also covers session behavior changes, new MCP capabilities, breaking changes and deprecations, and security updates. Since breaking changes and deprecations are explicitly on that list, the subscription addresses the concern you have about your server.